`client.Organization.Workspaces.RateLimits.Update` updates one workspace rate limit in the Anthropic Go SDK. It sends POST /v1/organizations/workspaces/{workspace_id}/rate_limits/{rate_limit_id} and returns `(*anthropic.WorkspaceRateLimit, error)`. Although the path contains two IDs, the method has a single positional string argument, `rateLimitID`, which is the rate limit's ID and not the workspace's. The last argument has the type `anthropic.OrganizationWorkspaceRateLimitUpdateParams`.

```go
client.Organization.Workspaces.RateLimits.Update(ctx context.Context, rateLimitID string, params anthropic.OrganizationWorkspaceRateLimitUpdateParams) (*anthropic.WorkspaceRateLimit, error)
```